Helen leads a two-person IT team at a nonprofit and wants bills and receipts tagged automatically. Reading through the email-agent demo in anthropics/claude-agent-sdk-demos, a Claude Agent SDK demo, she sees two ways of doing this in one example and asks which one is in use.

The example is the Finance Email Labeler, a listener (a TypeScript file that responds to email events). Option 1 is simple keyword heuristics and is marked as the current implementation:

```typescript
const hasFinanceKeywords = checkKeywords(email);
if (hasFinanceKeywords) {
  await context.addLabel(email.messageId, "Finance");
}
```

Option 2 is AI-powered. It calls `context.callAgent()` to have a Claude subagent analyze the email and return structured data, and it is marked as applying "when callAgent is implemented". Helen should therefore read the keyword check as the labeler's present behavior and the subagent version as the design that depends on `callAgent` being implemented.